API tracing is the OpenTelemetry feature that covers a Managed Agents session itself and the agent's work inside it, for example model requests and the tools that the API runs. SDK tracing in the Anthropic SDK handles the client side instead. It records the requests your code sends and, in the Python, TypeScript, and Go SDKs, the tools run by the session tool runner or by the environment worker of a self-hosted sandbox.